**A Claude citation runs from 2 to 3: how much was cited?**

Exactly one unit was cited, because the end value in a Claude API citation is never part of the range. Which unit depends on the document type. For a PDF, where pages are numbered from 1, it is the second page. For a custom content document it is the third item in the supplied `content` list, and for plain text the third character, since both are numbered from 0. The rule shared by all three is the exclusive end index.